The rulebook in the Claude Code Migration Kit changes role when a migration is a redesign rather than structure-preserving (same architecture, same data structures, new language). It becomes a design document stating what the new architecture is, instead of a lookup table of how each construct translates. The unit of work also changes, from a file to a module or subsystem. Behavior matching still works unchanged, because it never sees the internals.